The `daily-production-report` skill in Anthropic's Claude for Manufacturing plugin identifies four kinds of exception: late jobs, machines down, material shortages and quality holds. Each is stated with its impact on a commitment, read through the work order's `sales_order`, because an exception with no stated consequence is not actionable. Where the data holds no link from work order to sales order, the report says "commitment impact not traceable: no work order to sales order link in the ERP" once, with the count it affects. The order is never inferred from part and customer.